No second agent has to exist before a Claude Managed Agents (beta) agent can start delegating. If its job is shaped like "look into several things, then summarize", the place to begin is letting that one agent delegate to itself, and lower-cost workers can join as a second step. The configuration for this is a `multiagent` block whose roster, the list of agents available for delegation, contains only `{"type": "self"}`.

```python
"subagents": {"type": "enabled", "predefined_agents": [{"type": "self"}]}
```

This Python fragment sits inside the `multiagent` block. It is meant for splitting work, not for adding extra solvers or checkers that redo the same answer.